Every quarter, Priya, a finance analyst, opens a Word memo, three Excel workbooks, a PDF from the auditors and last quarter's PowerPoint deck, copies pieces into a chat, then pastes the answers into new files by hand.

Claude Cowork removes that shuffle once she gives Claude a folder. In the Claude desktop app, she adds a folder on her computer from the message box. Claude then reads every file inside it, whether Word docs, Excel files, PDFs, PowerPoints or anything else there, and saves its finished outputs back to that same location.

This folder choice is the most important setup decision for each new Cowork task, because the folder is where the work lives. Priya puts the quarter's files in one folder, adds it, describes the report she wants, and finds the result saved beside her source files.